**Briefing: Zoom Phone Paths and Operation IDs That Are Hard to Guess**

The Zoom Phone reference in the partner-built Zoom plugin (anthropics/knowledge-work-plugins) states that its methods and paths are generated from the official Zoom API Hub `paths` object. Several entries depart from the pattern of their neighbors and have to be copied exactly.

**Fax upload has no `/phone` prefix.** A fax file is uploaded with POST `/fax/files` (`UploadFaxFiles`). Sending a fax does use the prefix: POST `/phone/fax/documents` (`SendEFax`).

**Batch creation of locations has its own path.** Emergency service locations are batch-added with POST `/phone/batch_locations` (`batchAddLocations`), which is separate from `/phone/locations`.

**Two block-rule IDs are spelled "Extensiont".** An extension's inbound block rules live at `/phone/extension/{extensionId}/inbound_blocked/rules`. GET is `ListExtensionLevelInboundBlockRules`, but POST is `AddExtensiontLevelInboundBlockRules` and DELETE is `DeleteExtensiontLevelInboundBlockRules`.

**Two External Contacts IDs include an extra "A".** The tag has five operations. On `/phone/external_contacts`, GET is `listExternalContacts` and POST is `addExternalContact`. On `/phone/external_contacts/{externalContactId}`, PATCH is `updateExternalContact`, while GET is `getAExternalContact` and DELETE is `deleteAExternalContact`.

**Call pickup members are removed by extension ID.** Members of a call pickup group are listed with GET and added with POST on `/phone/group_call_pickup/{groupId}/members` (`listGCPMembers`, `addGCPMembers`). Removal extends the path by one segment: DELETE `/phone/group_call_pickup/{groupId}/members/{extensionId}` (`removeGCPMembers`).